Creators who want to prove they made a piece of work first can record a blockchain timestamp for it from Claude, or from any other AI agent enabled for MCP, the open standard for authenticated tool access that Claude uses. The Claude marketplace lists a connector for this purpose, spArxx.io, whose page at claude.com/marketplace/plugins/sparxx-io describes the service as zero-knowledge blockchain timestamping.